**Is moving a conversation up to a stronger Claude model a clean slate for preserved thinking? I assumed old edits stop mattering once a different model takes over.**

They still matter. When a `thinking` block is replayed, the Claude API runs two tests. The model check asks whether the current model reads blocks from the model that produced this one. The prefix check asks whether the conversation before the block is unchanged. Passing the first test sends the block on to the second. Claude Opus 5.5 reads Claude Haiku 5.5's blocks, so it also judges the history in front of them, and an edit made while Haiku 5.5 was answering is caught after the move. Changing the `model` field is not an edit, but it doesn't clear one either.